Organization owners in Claude for Government whose analytics connector requests from Claude Desktop are refused may be seeing default behavior, since the setting that provides this connector starts off and requests to the connector are refused in that state. Turning it on makes the connector available to those owners in Claude Desktop. On the admin portal's **Config** page, the setting is named **Organization Analytics connector**.